To show a wiki holding two figures apart, a tutorial needs figures that differ. One synthetic file supplies that: an EBITDA estimate prepared on a different basis from the company's reported number. It is one of two small files, labeled as synthetic, that play the part of internal documents. The rest of the corpus is public SEC filings on a real take-private deal that has been completed, pulled live from EDGAR since the repository does not contain them. Together they form the worked example of the knowledge-wiki quickstart in anthropics/claude-quickstarts.